**Handover note: finishing the Console setup before our first customer links**

You're taking over our OAuth app for Linked billing, the beta Claude Platform feature that lets customers pay for Claude API usage in our product through their own Claude organization. The app exists and its identity provider is saved. You need the Admin role for everything below.

Start on **Client authentication**. Don't hunt for the workspace setting yet, because it stays hidden until an operator is saved. Pick our back end's service account under **Operator service account** and click **Save**. Beneath it you'll then see **Default workspace for platform auth mode OAuth tokens**, which is the app's `connection_token_workspace_id` setting. Click **Choose workspace**, select one, and save.

We bill with customers' own access tokens. Each connection gives us one, and it expires within 1 hour, so we need refresh tokens, which fetch new access tokens without asking the customer again. Turn on **Offline access** on **Permissions**, and make sure the approval request asks for both scopes:

```
billing:attribution offline_access
```

Before you call it done, confirm each item on the app's page:

- No warning says that the app can't authenticate.
- **Client authentication** lists the identity provider and its **Expected audience**.
- That tab also lists the operator service account and the default workspace.
- **Permissions** has `billing:attribution` on under **Billing**.
- **Permissions** has **Offline access** on, which applies because we chose refresh tokens.

Then pause. A saved change can need a few minutes to reach `auth.claude.com`, Anthropic's authorization server, so leave that gap between your last save and the first link.